**I assumed I'd need to edit my Managed Agents cron expression twice a year so the 8 PM New York job doesn't drift an hour when the clocks change. Right?**

No edit is needed. Scheduled deployments in Claude Managed Agents (beta header `managed-agents-2026-04-01`), which create an agent session each time a cron schedule fires, match literal wall-clock time in the timezone you set. This schedule fires at 8:00 PM local time whether New York is on EST or EDT:

```json
{
  "type": "cron",
  "expression": "0 20 * * *",
  "timezone": "America/New_York"
}
```

The local time holds steady across daylight saving changes. The exception to watch is the 1-3AM local window: a time that doesn't exist on a spring-forward day is skipped, and a time that occurs twice on a fall-back day fires twice. An 8 PM job is outside that window.